The Azure vault at a veterinary scheduling startup holds a dozen keys, and the developer wants Anthropic to use only the one made for the clinic assistant. For customer-managed encryption keys (CMEK) on Claude Platform or Claude Enterprise, the role goes on the individual key, not the whole vault. She assigns **Key Vault Crypto Service Encryption User** to Anthropic's service principal, `anthropic-cmek-client-us`:

```bash
VAULT_ID=$(az keyvault show --name <your-vault-name> --query id -o tsv)

az role assignment create \
  --role "Key Vault Crypto Service Encryption User" \
  --assignee-object-id <sp-object-id> \
  --assignee-principal-type ServicePrincipal \
  --scope "${VAULT_ID}/keys/<your-key-name>"
```

The `/keys/<your-key-name>` suffix narrows the scope to her key. For `<sp-object-id>`, she pastes the `id` field returned when she ran `az ad sp create --id 8635ae1a-3e5d-44e8-a4ed-e0f614466f87`. The role lets Anthropic's application read the key's metadata and use it to wrap and unwrap other keys.